More than 65 million creators use one AI platform for making and editing video, images and audio, according to that platform's own Claude Marketplace listing. A creator supplies footage, product shots and brand assets, and the generation and editing work proceeds from those inputs. The platform that carries this figure is Runway Creative, listed on the marketplace under the name Runway.